**When the probe needs an extra flag for betas**

An application whose live requests opt in to some additional beta should have its preserved-thinking test do the same. Preserved thinking, on Claude Opus 5.5 and similar models, checks each `thinking` block against the history sent before it. On the Claude API, a plain run of the Python script `drop_block_probe.py` already works, since it never omits `thinking-binding-controls-2026-08-01`. Only the application's further betas have to be supplied, through `--beta <value>`.